**Session transcripts: self-hosted versus Anthropic-run Managed Agents**

A session transcript is the history of a Claude Managed Agents session. With self-hosted Managed Agents, you store each transcript yourself, though model calls carry the conversation to your inference provider, the service that answers those calls. When Anthropic runs Claude Managed Agents, Anthropic stores transcripts until you delete them. That includes self-hosted sandboxes, where you host only the sandboxes and Anthropic runs the rest. Legacy zero data retention (Legacy ZDR) doesn't cover the transcripts that Anthropic stores.